**Key, bucket, or unknown: identifying what refused a flagged message read**

Sometimes Anthropic can't determine whether your bucket or your customer-managed key turned down a request to read a flagged message. The Safety Cases API then answers 400 with `customer_storage_refusal_unattributed`, and you need to inspect both. A refusal traced to the bucket is reported as `storage_bucket_unreadable`, while one traced to the key is `cmek_key_disabled`. All three are found in the field `error.details.error_code`. Retry once you've fixed the problem, and contact your Anthropic account team if the 400 persists.